`DROP DATABASE` removes the `_upgraded` database that a self-hosted Claude Managed Agents restore leaves behind, permanently deleting what clients wrote between the backup and the restore. On Kubernetes, run it as a database administrator while connected to the `postgres` database:

```sql
DROP DATABASE <database>_upgraded;
```

On Docker Compose, run it through the `postgres` service from the old Compose directory:

```bash
docker compose exec -T postgres sh -c 'psql -U "$POSTGRES_USER" -d postgres -c "DROP DATABASE ${POSTGRES_DB}_upgraded"'
```